To limit where requests to Claude can come from, the developer of a film studio's shot-list organizer has started sketching a small proxy server that would sit in front of the model endpoint and filter callers.

Before building it, she should look at what Claude in Microsoft Foundry allows at the resource level. A Foundry resource is the container that holds security and billing configuration, and Claude deployments, the model instances called through the API, live inside it. To restrict network access, you can add that resource to a private network, namely an Azure Virtual Network. Microsoft's guide to configuring a private link for Foundry covers the steps.

The thing she adds to the network is the resource, the one whose name appears in `https://{resource}.services.ai.azure.com/anthropic/v1/*`.